Claude Opus 5.5, Claude Opus 5, Claude Sonnet 5.5 and Claude Haiku 5.5 have classifier refusals available in the Messages API on every listed cloud platform. That means Amazon Bedrock, Amazon Bedrock (bedrock-runtime), Claude Platform on AWS, Claude Models on Google Cloud (Anthropic managed and Google managed) and Microsoft Foundry (hosted on Anthropic and hosted on Azure). A classifier refusal is a normal response in which a safety check has declined the request.